An analyst at a research institute loads the annual report into a question-answering tool that a colleague built with Claude on Vertex AI. The report has one part on medical research and another on software engineering. He types, "How many bugs did engineers fix this year?" and the tool pulls up medical research content.

The tool uses RAG (Retrieval Augmented Generation), which retrieves pieces of a document, called chunks, and places them in the prompt. When a document is chunked poorly, the wrong part can be retrieved simply because a word appears there in a different sense. Here the medical part happened to contain the word "bug", so it was chosen over the software engineering part. The colleague should revisit the chunking strategy, aiming for chunks that hold together in meaning and carry enough context to show what they are about.